**Q: I just want one team trying Claude Desktop on 3P on Amazon Bedrock this week. What's the quickest way, and can I keep it when we go company-wide?**

A: Start with a bearer token, set through `inferenceBedrockBearerToken`. It is the simplest authentication approach for Amazon Bedrock, it fits a proof of concept or a single team, and nothing has to be prepared on each device.

Plan to move off it before you go company-wide. The token is a long-lived secret distributed in the managed profile, and everyone shares the same key, so CloudTrail gets no per-user identity. It is not recommended for broad rollout. For a wide deployment to people without AWS tooling, in-app AWS sign-in (the `inferenceBedrockSso*` keys) is the approach that fits.